**Decision guide: code quality questions, answered the way Ramp did**

Boris Cherny of Anthropic asked Ramp CTO Rahul Sengottuvelu and Staff Software Engineer Austin Ray, in an Office Hours conversation, how they think about code quality while scaling agents. Their replies map onto five decisions.

**Is this problem a good place for agent-written code?** Sengottuvelu's test had two parts: Ramp can be sure that the effects of a bug would be extremely constrained, and the work has an upside. He said Ramp was finding more problems of that kind and applying agents to them.

**What needs preparing before output grows?** Verification loops, especially CI and CD. Ramp was readying them, he said, because it expected a massive increase in productivity with the next few models.

**Should a review check stay in place?** Ray said Ramp changes what its reviewers look for over time. Smarter models stop making certain classes of mistakes, in his account, and reviewer tokens are not worth spending on those anymore.

**Where does a team's accumulated knowledge go?** Ramp invested in its own code review bot, built on Inspect, its background agents API. According to Sengottuvelu, the bot pulls from memories of things Ramp especially wants to look for. Certain teams also write their own skill files, which codify what they have learned over the years and let people move a little faster.

**When an agent goes wrong, benchmark or trace?** Sengottuvelu leaned toward the individual trace, the sequence of steps the agent took. He granted that aggregate benchmarks give a lot of cross-model information, but said there is usually a "correct trace." The work is to identify the command the model should have run and ask whether a context issue or a missing tool kept it from getting there.